**Q: Who signs off on edits to an MCP extension? Do I have to wait for the Core Maintainers every time?**

You don't. Changes to a Model Context Protocol extension are approved by that extension's own Extension Maintainers, the people listed in the repository's `MAINTAINERS.md`, and Core Maintainer review is not required.

A single exception applies, which is a change of stage. MCP extensions sit at Experimental, Beta or Stable, and moving from one stage to another needs a Core Maintainer's approval. Adding an optional field to a Beta extension is therefore a matter for its Extension Maintainers, while the PR that moves an extension into `specification/beta/` goes to a Core Maintainer.